# Worked example: reading a List Memory Versions response

A developer calls the Claude API's beta List Memory Versions endpoint, which returns the change history of a memory store, and sets no query parameters. The 200 response looks like this, with the `redacted_by` field left out of the excerpt:

```json
{
  "data": [
    {
      "id": "memver_011CZkZBJq5dWxk9fVLNcPht",
      "created_at": "2026-03-15T10:00:00Z",
      "memory_id": "mem_011CZkZ9X2dpNyB6YbtxvB6e",
      "memory_store_id": "memstore_01Wf3kQ8tZxB2mVr7HcJ4aNd",
      "operation": "created",
      "type": "memory_version",
      "content": null,
      "content_sha256": "ba7936d94c84d948a2232088f78228f175df6a8353b2d5bc9228eee5794a0024",
      "content_size_bytes": 28,
      "created_by": {
        "session_id": "sesn_011CZkZAtmR3yMPDzynEDxu7",
        "type": "session_actor"
      },
      "path": "/preferences/formatting.md",
      "redacted_at": null
    }
  ],
  "next_page": "page_MjAyNS0wNS0xNFQwMDowMDowMFo="
}
```

**What the object is.** Its `type` is `"memory_version"`, and three prefixed IDs locate it: `id` (`memver_...`) names the version, `memory_id` (`mem_...`) names the memory, and `memory_store_id` (`memstore_...`) names the store. The remaining fields are `created_at`, `operation`, `content`, `content_sha256`, `content_size_bytes`, `created_by`, `path`, `redacted_at` and `redacted_by`.

**Why the text is missing.** List operations default to the `basic` view, so a request with no `view` parameter returns `content` as `null`. This version is neither redacted nor deleted, so it still reports its hash, its size of 28 bytes and its path, `/preferences/formatting.md`.

**Who wrote it.** A `created_by` value with `"type": "session_actor"` and a `sesn_...` `session_id` means that an agent wrote the version during a session. It identifies the session itself, not the user or API key that started the session.

**Whether there is more.** The versions arrive in the `data` array, and `next_page` is a string here, so further results exist. The developer sends that string as the `page` query parameter to continue.